**Q: `ant beta:worker` showed up while I was exploring the CLI. What feature is that for?**

It belongs to self-hosted sandboxes in Claude Managed Agents. The `ant` CLI, Anthropic's command-line tool, has two commands for it:

```
ant beta:worker poll
ant beta:worker run
```

Polling isn't the only mechanism in this area, since self-hosted sandboxes also support webhook-driven wake. Memory stores are supported as well, and three names go with them: `ANTHROPIC_WORK_SECRET`, `memory_sync_interval` and `memory_sync_deletions`. If you see any of those in a teammate's worker setup, they relate to memory stores in a self-hosted Managed Agents sandbox.